Claude Haiku 5.5 is available on seven platforms:

- Claude API
- Amazon Bedrock
- Amazon Bedrock (bedrock-runtime)
- Claude Models on Google Cloud (Google managed)
- Microsoft Foundry
- Claude Platform on AWS
- Claude Models on Google Cloud (Anthropic managed)

The model ID is `claude-haiku-5-5` on five of them. Amazon Bedrock uses `anthropic.claude-haiku-5-5`, and Amazon Bedrock (bedrock-runtime) uses `global.anthropic.claude-haiku-5-5`.